**Q: I installed a plugin on my laptop at user scope, so it should follow me into Claude Code cloud sessions too, shouldn't it?**

It won't. Plugins installed on your computer at user scope or local scope aren't available in Claude Code cloud sessions.

To use a plugin in a cloud session, add it to your claude.ai account at claude.ai/customize/plugins and then start a new session. That page offers three routes: pick a listed plugin, add a marketplace (a catalog of plugins), or upload a plugin.

On Team and Enterprise plans, you may not have all three, because an Owner controls which of these options you can use.